Two managers at a publishing house disagree. The engineering manager wants one way of running Claude on AWS for developers, the operations manager wants another for staff, and both assume the company must pick a single winner.

Anthropic's on-demand webinar "Enterprise Transformation with Claude on AWS: Paths to Production" challenges that assumption: it says most enterprises end up running more than one path. The paths it presents are Claude Platform on AWS, Claude on Amazon Bedrock, Claude Enterprise in AWS Marketplace and Claude Desktop on Amazon Bedrock.

Watching it would give the managers three things. It covers which path fits which workload and why most enterprises run several. It shows what Claude Code looks like live on each path. It also covers how real customers chose, what they were solving and what shipped. The speakers are Jamal Arif and Scott Munson of Anthropic and Ayan Ray of AWS.